Seth Hain, SVP of R&D at Epic, was one of the leaders who took part in Anthropic's event "The Briefing: Enterprise Agents". He sat down with Jonathan Dahlberg, head of Anthropic's applied AI team. Their conversation covered three subjects: how Epic, the company behind MyChart, was deploying AI, what had surprised it along the way, and what was ahead for healthcare in 2026. Anthropic published the exchange as a Q&A edited for length and clarity.